**Why would I get `requires_action` twice in a row with no sign that the agent saw my reply in between?**

Look for a `session.error` between the two idle events. In a Claude Managed Agents (beta) session with async tools, an `exhausted` error (its `retry_status` has the type `exhausted`) from outside a model request can come just as the server starts to run the thread again. If the thread was at `requires_action` and a call is still waiting on you, it goes idle with `requires_action` a second time.

Its scripts remain open. The answer or message that you sent sits unread until the thread gets its next input, which explains the silence. Suppose three calls were waiting and you answered one: that answer is unread until you send something further.